**Is `content` a string or an array?** *I typed message content as a string in my Claude Messages API wrapper, and the tool flow doesn't fit it.*

Both forms turn up in a single tool loop. Anthropic's weather example writes the opening question as a plain string:

```json
{ "role": "user", "content": "What should I pack for Lands End today?" }
```

The other messages use an array of blocks, each with a `type`. The first response holds `thinking` and `tool_use` blocks, the later `user` message holds a `tool_result` block, and the final response holds a `text` block:

```json
"content": [{ "type": "text", "text": "Bring a windbreaker, sunglasses, and water." }]
```

Let your message type accept either a string or a list of typed blocks.